A help-desk bot catches up after a restart by reading past events and then subscribing to new ones. Occasionally a tool request that arrived between those two steps is missed.

The order should be reversed for a Claude Managed Agents (beta) session. Open the stream first and list the history second, so that no event falls between them. This holds for the first connection and for every reconnection. In TypeScript, the reference custom tool loop (SDK 1.19.0 or later) does this inside its reconnect loop:

```typescript
stream = await sessions.events.stream(session.id);
if ((await sessions.retrieve(session.id)).status === "terminated") break;
for await (const event of sessions.events.list(session.id)) track(event);
for await (const event of stream) track(event);
```

`sessions` is the client's `beta.sessions`, and `track` is the bot's event handler, which skips IDs it has already seen. The `retrieve` check ends the loop when the session's status is `terminated`.